**Q: .NET dev here. How does incremental output work when Claude's C# SDK is running my tools for me?**

Create the beta tool runner with `client.Beta.Messages.ToolRunner`, passing a `MessageCreateParams` and your tools, then call `runner.Streaming()`. That method returns a nested async sequence with one inner stream for each API call, so you consume it with two `await foreach` loops. `calculateSumTool` below is a tool you have already defined.

```csharp
var client = new AnthropicClient();

var runner = client.Beta.Messages.ToolRunner(
    new MessageCreateParams
    {
        Model = Model.ClaudeOpus5_6,
        MaxTokens = 1024,
        Messages = [new BetaUserMessageParam { Content = "What is 15 + 27?" }],
    },
    [calculateSumTool]
);

await foreach (var stream in runner.Streaming())
{
    await foreach (var streamEvent in stream)
    {
        // handle each event
    }
}
```

The tools go in as the second argument, separate from the message parameters.